The tips in the /signature-request skill, from Anthropic's Legal Productivity Plugin, include two pieces of advice beyond checking entity names. "Verify authority" means making sure each signer is authorized to bind their organization. "Keep a copy" means filing executed copies in cloud storage or the CLM (contract lifecycle management system), written as `~~cloud storage` and `~~CLM`, immediately after execution.